**Scopes for adding, changing and removing peering numbers in Zoom Phone Provider Exchange?**

Each action has its own verb on the same resource name, `peering_number`. The granular OAuth scopes reference in the Zoom plugin for Claude (anthropics/knowledge-work-plugins) maps "Add peering phone numbers" to `phone:write:peering_number`, "Update peering phone numbers" to `phone:update:peering_number`, and "Remove peering phone numbers" to `phone:delete:peering_number`. All three appear only with a suffix, so the full strings are:

```
phone:write:peering_number:admin     phone:write:peering_number:master
phone:update:peering_number:admin    phone:update:peering_number:master
phone:delete:peering_number:admin    phone:delete:peering_number:master
```

Adding uses `write` while changing an existing number uses `update`, so the two operations are covered by different scopes.